Oleg works on search at a company where dozens of teams share one huge repository. During his Claude Code sessions, guidance written by other groups keeps turning up in Claude's context, and none of it concerns his code. He considered keeping a private copy of the repository with those files deleted.

The files are other teams' CLAUDE.md files, the markdown instructions Claude Code reads to learn a project's conventions. Claude Code loads them from the working directory and the directories above it at launch, and from subdirectories once Claude reads, writes, or edits another file there. In a large monorepo, that reach can pick up instructions meant for someone else.

The setting made for this case is `claudeMdExcludes`. With it, Oleg has Claude Code skip those other teams' CLAUDE.md files, so the files can stay in the repository untouched.